`getStorageRegion()` is the data residency example in the Zoom plugin's Marketplace Publishing & ISV Guide (Anthropic's knowledge-work-plugins GitHub repository). For a multi-tenant Zoom app, one serving many customer accounts, it reads `data_residency_region` from the account info and returns a storage region, defaulting to `us-east-1`. `storeData()` then writes the data with a storage client for that region.

```javascript
async function getStorageRegion(accountId) {
  const accountInfo = await zoomClient.getAccountInfo(accountId);
  
  // Map Zoom data center to storage region
  const regionMap = {
    'US': 'us-east-1',
    'EU': 'eu-west-1',
    'AU': 'ap-southeast-2',
    'IN': 'ap-south-1'
  };
  
  return regionMap[accountInfo.data_residency_region] || 'us-east-1';
}

async function storeData(accountId, data) {
  const region = await getStorageRegion(accountId);
  const regionalStorage = getStorageClient(region);
  
  await regionalStorage.put(data);
}
```